Having cloned the Computer Toolset Quickstart from Anthropic's anthropics/claude-quickstarts repository, a freelance developer sees several files and wonders which to open first, and whether she could later swap in her own code for controlling the desktop.

The README says to start with `run.py` (Python) or `run.ts` (TypeScript). That file builds the example driver, the component that executes desktop actions, hands it to the SDK's tool runner, and prints each of the model's messages as it arrives: its tool calls, then its final answer.

Swapping is possible because `run` uses only the SDK's abstract toolset. Any other driver works in the same four steps: build it, pass it in `tools`, loop over the tool runner, and close it when the loop ends.